**`media_processing_failed` (Claude Messages API)**

`media_processing_failed` is returned by the Claude Messages API with HTTP status 400 when the content of one or more images or documents is unusable. It covers three causes: the content is corrupt, it is not the kind of file that the block takes, or it cannot be rendered. The remedy is to replace or remove each block in `paths` and then retry. Token counting (`POST /v1/messages/count_tokens`) has a particular behavior here: it stops at the first PDF that fails and then lists only that block.

```
error_code: "media_processing_failed"
```